**Worked example: from an aging report to a corrected ledger with NumbersGame MCP**

A bookkeeper has connected a client's books to Claude through NumbersGame MCP, which works with QuickBooks Online and Xero. The session below is hypothetical and uses only abilities given in the product's Claude marketplace listing.

1. **Start with a report.** The bookkeeper asks for AR aging, the report of what customers owe and for how long. It is one of the standard financials that NumbersGame MCP pulls, along with AP aging (what is owed to vendors), P&L, balance sheet, cash flow, trial balance, general ledger and transaction lists.

2. **Open a total.** One customer's balance looks high, so the bookkeeper drills from that figure straight into the underlying transactions.

3. **Search for detail.** Next comes a search of that customer's invoices. Search also covers bills, journal entries, purchases, deposits, customers, vendors, items and accounts, and it accepts any field that the ledger will filter on.

4. **Apply a credit.** The customer holds an unused credit memo. The listed tool for applying one is `apply_credit_memo`; its counterpart for credits from a vendor is `apply_vendor_credit`.

5. **Remove an error.** One invoice was entered twice. NumbersGame MCP can void or delete records that shouldn't be there.

6. **Send and document.** The remaining invoice is emailed to the customer, which the product can also do for estimates and purchase orders. The bookkeeper then attaches a supporting document, an option available for any record.

7. **Turn to payables.** An open purchase order now needs to become a bill, and `convert_purchase_order_to_bill` is the tool listed for that conversion.